PreToolUse, PostToolUse and SessionStart are the three hooks included in SpecSheriff, a Claude marketplace plugin for spec-anchored development. Each one runs at a different moment. PreToolUse runs before a tool call, and PostToolUse runs after a tool call. SessionStart is tied to the session rather than to a tool call, and it runs when a session starts.